When no request in a sample sends earlier reasoning back to the Claude API, the preserved-thinking check has nothing to drop, so the results look ideal without saying anything about the application. Suspect the sample before drawing conclusions about the code, and do so on each run, not only the first. The safeguard is a warning from the `drop_block_probe.py` replay script, raised when the highest number of thinking blocks replayed anywhere in a conversation is zero.